`served_version_id`, the body parameter of the Update Plugin endpoint in the Claude Enterprise Plugins API, has three uses that depend on which version it names. An earlier version rolls the organization-owned Plugin back. A later version starts serving a version that was stored without being served. The version already served is pinned with no change to what members receive. All three uses pin the served version, and pinning cannot currently be undone through the API or in claude.ai.